**Q: Claude for Work and the API: commercial or consumer?**

Both are commercial. Anthropic's Privacy Center names Claude for Work and the Anthropic API as examples of its commercial products. The other category, consumer products, includes Claude Free, Pro and Max, plus Claude Code when it is used from an account on one of those plans.

The label tells you which privacy guidance to read. If you use Claude for Work or call the Anthropic API, the material written for commercial products is the relevant one. For example, that is where Anthropic states that ad hoc (one-off) deletion is not supported for paid API customers.